`AllowAnthropicCMEKDescribe` is the statement in the AWS KMS key policy for Claude customer-managed encryption keys (CMEK) that lets Anthropic's role call `kms:DescribeKey`. It carries no condition:

```json
{
  "Sid": "AllowAnthropicCMEKDescribe",
  "Effect": "Allow",
  "Principal": {
    "AWS": "arn:aws:iam::915198916910:role/anthropic-cmek-client-us"
  },
  "Action": "kms:DescribeKey",
  "Resource": "*"
}
```

The same role's `kms:Encrypt` and `kms:Decrypt` permissions come from a different statement, `AllowAnthropicCMEKCrypto`, which applies only when the encryption context matches the organization UUID.